# Test plan: a client library that edits Claude conversations in flight

This plan covers a wrapper around the Claude Messages API, tested with `claude-sonnet-5-5`. The wrapper appends `role: "system"` messages (mid-conversation system messages, stable) and can place `tool_addition` or `tool_removal` blocks in them (mid-conversation tool changes, beta).

**Case A: header selection for tool changes.** Assert that the wrapper picks this beta header per platform.

| Platform | Header to send |
| --- | --- |
| Claude API | `inline-tools-2026-09-15` |
| Claude Platform on AWS | `inline-tools-2026-09-15` |
| Claude Models on Google Cloud (Anthropic managed) | `inline-tools-2026-09-15` |
| Microsoft Foundry | `inline-tools-2026-09-15` |
| Amazon Bedrock | `mid-conversation-tool-changes-2026-07-01` |
| Claude Models on Google Cloud (Google managed) | `mid-conversation-tool-changes-2026-07-01` |

The first four rows accept either header, with `inline-tools-2026-09-15` as the one to prefer. The last two have no alternative.

**Case B: routing on Bedrock.** Every platform in the table offers mid-conversation system messages as a stable feature. On Amazon Bedrock's `bedrock-runtime` they are limited to InvokeModel, so the wrapper must never send them through Converse.

**Case C: undeclared name.** With only `get_weather` in `tools`, send this block:

```json
{"type": "tool_addition", "tool": {"type": "tool_reference", "name": "get_tides"}}
```

Expect a 400 error. Assert `error.details.error_code` equal to `tool_reference_unresolved` in the Claude API run only, since that code is specified for the Claude API.

**Case D: position.** The wrapper should refuse to put a tool-change message directly after a paused turn, and it should honor the usual placement rules for mid-conversation system messages everywhere else.